An engineer at a manufacturer maintains a staff-only assistant for equipment manuals and also works with the security team, which sends requests under Anthropic's Cyber Verification Program. She assumes that one approval will let all of this traffic use Covered Models, the models that require data retention, under the organization's existing Legacy zero data retention (Legacy ZDR).

The data retention exemption on Claude Platform is narrower than that. It covers only organizations that are for internal use and don't have HIPAA readiness turned on, so she should confirm both conditions for the organization behind the manuals assistant. And when the exemption comes from the Enterprise Frontier Safeguards (EFS, in beta) application, it doesn't cover Cyber Verification Program requests. The manuals assistant can qualify, while the security team's program requests fall outside an exemption obtained this way.